`/plugin-audit` is a slash command that belongs to Living World Kit Lite for RPG Maker, oasis-b's plugin for Claude. Its subject is the plugin list of the RPG Maker project itself. The command checks that list for order problems and for conflicts, and it also summarizes what each plugin in the list does.